**Logging views of Claude project documents**

Viewing a document in a Claude project is one of the events that the Compliance API activity feed reports. A consumer can depend on two identifiers in such a record: the document's ID in `claude_project_document_id` and the project's ID in `claude_project_id`. The name is less dependable, since `filename` can be left out or set to null. Records of this kind are `ClaudeProjectDocumentViewed` objects, and their type value is `claude_project_document_viewed`.